A network forward proxy can end up able to issue its own requests to your MCP servers in a Claude Enterprise MCP tunnel. This happens once the tunnel client's image trusts that proxy's certificate authority (CA), so each server should require OAuth. The arrangement also calls for WebSocket settings on the proxy, and it is appropriate only when you are willing to trust the proxy with the connect token as well as the setup token. The choice that leads here is "Inspect all connections".